**I heard the RAG part of Anthropic's Claude API course only talks about embeddings and skips keyword-style search. True?**

That's not accurate. In the Claude Academy course "Building with the Claude API", the module "RAG and Agentic Search" has a lesson on text embeddings, and it also has one on BM25 lexical search. The full sequence starts by introducing Retrieval Augmented Generation (RAG), then covers text chunking strategies, text embeddings, the full RAG flow and implementing that flow. BM25 lexical search comes next, and the module's last lesson is about a multi-index RAG pipeline.